**Q: For mutual TLS with Claude Desktop on 3P, could I copy one PEM certificate and key to every laptop? Also, on some machines the key won't export from the certificate store.**

Give each device its own certificate instead of sharing one. In Claude Desktop on third-party (3P), sessions read the client certificate and private key from PEM files, and commands in a Code session may be able to read those files. Also limit read access to the files to the users who run Claude Desktop on that device. Where the private key can't be exported from the operating system's certificate store, issue a separate certificate as files. The certificate in the store still serves the app's own requests, such as **Test connection**.